**`res.status(200).send()` first in a Zoom RTMS webhook handler**

In the Zoom plugin's RTMS webhooks reference, `res.status(200).send()` is the first thing a handler does when Zoom delivers an RTMS webhook event. The handler acknowledges with HTTP 200 immediately and only afterwards processes the event asynchronously. The reference labels the reverse order, awaiting heavy work before replying, as wrong, because Zoom may retry while it waits.

```javascript
// CORRECT: Respond first, process async
app.post('/webhook', (req, res) => {
  res.status(200).send();  // IMMEDIATELY!
  
  // Then process asynchronously
  handleRTMSEvent(req.body);
});
```